**Desktop control or webpage interaction: which tool fits**

The working environment points to the right Claude API tool. When the task is moving through webpages, reading them, and interacting with them in a browser environment of your own, the match is the browser use tool. When the task involves a desktop, with screenshots plus mouse and keyboard control, the match is the computer use tool. Your application carries out the calls in both cases, following schemas from Anthropic, because both belong to the Anthropic-schema client tools.